To start a new project in which Claude drives a browser through Playwright, a developer needs a browser tool, an API integration and a user interface. Anthropic's Browser Automation Demo (claude-quickstarts, `browser-use-demo`) offers a template for all three. The tool comes from copying `browser.py` and `browser_tool_utils/`. The API integration comes from adapting `loop.py`. For the interface, the developer either builds one or begins with `streamlit.py`.